**Code review: a Python job that collects an agent's outputs**

The change under review saves the files from one session on a self-hosted Claude Managed Agents server, where the Files API is in preview. It uses the Python SDK with a client that is pointed at the team's server. Imports are omitted.

```python
client = Anthropic()
session_id = os.environ["SESSION_ID"]
betas = ["managed-agents-2026-04-01", "self-hosted-files-2026-12-09"]

for file in client.beta.files.list(scope_id=session_id, betas=betas):
    if file.downloadable:
        with client.beta.files.with_streaming_response.download(
            file.id, betas=betas
        ) as content:
            content.stream_to_file(file.id)
```

**Comment 1: state who runs it.** The author tested with the server API key. That key has the same reach as an administrator: every file on the server. A passing test therefore says little about a teammate with the `developer` or `user` role, who reaches only personal uploads and the files of sessions that the teammate can read.

**Comment 2: a file ID grants nothing.** The description suggests that colleagues swap IDs to reuse each other's uploads. For the `developer` and `user` roles, another person's upload is out of reach unless it is among the files of a readable session.

**Comment 3: check the policy rules.** This deployment runs its own authorization service. File actions carry the `file:` prefix, such as `file:get` and `file:attach`, and that service needs rules for them. Confirm that the rules exist before merging.

**Approved as written:** the `file.downloadable` check, because the list includes the caller's own uploads and uploads can't be downloaded. Saving under `file.id` is also right, since file names can repeat, and so is passing `betas` on each call.